While a dog-grooming salon's booking agent waits for a custom calendar tool to return open slots, the owner announces that large breeds are mornings only. The backend forwards the rule at once and gets a rejection, although the primary model, Claude Haiku 5.5, supports mid-session system context.

The problem is timing. The Claude Managed Agents session is idle with `stop_reason: requires_action`, blocked on a `user.custom_tool_result` or `user.tool_confirmation`. In that state a `system.message` is accepted only when it trails a tool result event in the same request. Sent alone, or next to a `user.message`, it is rejected until the pending tool events are resolved.

The backend should build one request to `POST /v1/sessions/{id}/events` with the `user.custom_tool_result` holding the slots first and the `system.message` about large breeds after it. Async tools are the exception: with them, the `system.message` can also follow a `user.message` in the same request.